`anthropic.lib.tools.mcp` is the module of the Anthropic Python SDK that exposes the client-side MCP helpers, which convert Model Context Protocol (MCP) types to Claude API types. Four functions are imported from it: `async_mcp_tool` for tools, `mcp_message` for prompt messages, and two for resources. They come with the `mcp` extra, which needs Python 3.10 or later.

```python
from anthropic.lib.tools.mcp import (
    async_mcp_tool,
    mcp_message,
    mcp_resource_to_content,
    mcp_resource_to_file,
)
```